A developer building a dependency-upgrade bot already gives Claude web search and a shell command runner. She now wants a stronger model to weigh in on the plan, and she assumes that needs a second request pipeline.

One request is enough. The advisor tool (beta, header `advisor-tool-2026-03-01`) lets the model doing the work, called the executor, consult a higher-intelligence advisor model mid-generation. It composes with server-side tools and client-side tools alike, and all of them go in the same Messages API `tools` array. This Python list holds web search, the advisor and a custom tool:

```python
tools = [
    {"type": "web_search_20250305", "name": "web_search", "max_uses": 5},
    {"type": "advisor_20260301", "name": "advisor", "model": "claude-opus-5-6"},
    {
        "name": "run_bash",
        "description": "Run a bash command",
        "input_schema": {
            "type": "object",
            "properties": {"command": {"type": "string"}},
        },
    },
]
```

The custom `run_bash` tool is defined by `name`, `description` and `input_schema`.